A colleague pings the developer of a karaoke song recommender: could she run a quick model listing under the demo workspace's login? Her terminal is set up for the main workspace and she wants it left that way.

With Anthropic's `ant` CLI she can choose a profile, meaning a named saved login, for one command only. Either a flag or an environment variable does it:

```sh
ant --profile demo models list
ANTHROPIC_PROFILE=demo ant models list
```

Both forms are one-offs and leave her default profile alone, unlike `ant profile activate demo`, which switches the default. They differ when an old key is exported. From `ant` 2.17.0, `--profile` makes the request ignore `ANTHROPIC_API_KEY` and `ANTHROPIC_AUTH_TOKEN`, while a profile named in `ANTHROPIC_PROFILE` is still overridden by either variable. Before 2.17.0, those variables override both forms.